Three routes exist for getting a PDF to Claude through the Messages API: pointing to a URL, embedding base64-encoded data, or referencing a Files API upload by `file_id`. Not all platforms allow every route; Amazon Bedrock, for instance, takes only base64. Whichever kind is chosen, it goes in as the source of a content block whose type is `document`.